**`No frontmatter block found` and `YAML frontmatter failed to parse: <error>`**

`claude plugin validate` in Claude Code reports these messages when it validates a plugin directory and finds a skill, agent, or command file whose YAML frontmatter is missing or invalid. Add the frontmatter, or repair it, between `---` delimiters. Of the two, `No frontmatter block found` is a warning, and it makes validation fail only when you pass `--strict`.